An equity research initiation report needs every input to be publication-ready, so a gap in the earlier work should halt assembly rather than be filled with placeholders or substitute sections. That reasoning underlies a rule in the initiating-coverage skill from the anthropics/financial-services repository. When the research, model, valuation or charts from Tasks 1 through 4 are not finished, Claude's instruction is to stop, name the outstanding tasks to the user, and leave Task 5 (Report Assembly) unstarted.